A data-protection analyst at a design agency watches which labeled documents staff add to Claude. Her alert script expects a list of labels, and one record carries none, only a status she has not handled.

The record comes from the Compliance API activity feed, read with GET `/v1/compliance/activities`. A `claude_file_text_extracted` activity reports, in `purview_sensitivity_labels`, what was learned about the file's Microsoft Purview sensitivity labels. When that object's `type` is `"not_applicable"`, labels are simply not read from files of that type. The status holds whether or not such a file could hold a label, so she cannot treat it as proof that the file was unlabeled.

```json
"purview_sensitivity_labels": { "type": "not_applicable" }
```

Her script should handle this case separately from `"found"`, `"unreadable"` and `"not_checked"`, the other three possible types.